**Reporting a missing parameter from a Kotlin MCP tool**

Suppose a weather alerts tool on a Model Context Protocol (MCP) server is called without its required `state` argument. The handler has nothing to look up, so it stops and says what is missing. With the MCP Kotlin SDK (0.16.0), it exits the `server.addTool` lambda through `return@addTool` and hands back a result whose content is a one-item list of `TextContent` describing the problem. That result is a `CallToolResult` with the flag `isError` set to `true`.

```kotlin
return@addTool CallToolResult(
    content = listOf(TextContent("The 'state' parameter is required.")),
    isError = true,
)
```